**Design note: what to tell a team about data sent to the Anthropic API**

*Context.* A team is adding Claude to an internal drafting tool through a paid Anthropic API account and wants a short, accurate description of data handling for its project wiki.

*Product category.* Anthropic's Privacy Center counts the Anthropic API, along with Claude for Work, among its commercial products. The wiki entry should therefore draw on Anthropic's commercial guidance.

*Training.* A first draft read, "Anthropic never trains on anything we send." That wording drops a condition. The accurate version is: "Data sent via the Anthropic API is not used by Anthropic for training, unless we have an agreement with Anthropic that states otherwise." Keeping the exception in the sentence tells readers that such an agreement, if the team has one, changes the answer.

*Retention.* The draft also tried to describe from memory how requests are stored. The better choice is to refer readers to Anthropic's own information on data retention practices, which is where Anthropic explains to paid API customers how their data is kept. This reference matters because those customers cannot have data deleted ad hoc, meaning removed as a one-off on request.

*Resulting entry.* "Our tool uses the Anthropic API, a commercial Anthropic product. Anthropic does not train on this data unless an agreement with us says otherwise. For how the data is kept, see Anthropic's data retention practices."